**Turning the Linear agent into a coordinator**

To have the agent in the Linear × Claude Managed Agents quickstart coordinate subagents, list them by path in its definition file, `agents/linear-assistant.md`, with the type set to `coordinator`:

```
multiagent: {type: coordinator, agents: [./<other>.md]}
```

Each subagent is referred to by its Markdown file, such as another `agents/<name>.md`. Resolving the path and pinning the version are both handled by the `ant apply` command. In the quickstart's CLAUDE.md, this coordinator and subagent roster setup is listed as the Multiagent extension.